A new profile cannot be brought into being by writing config values to an unused name. In the Anthropic CLI (`ant`), a profile is a saved Claude API login, and a missing one gets created by signing in with `ant auth login --profile <name>`. To see which profiles you have, run `ant profile list`. Editing keys like `organization_id`, `base_url` or `workspace_id` on one of those existing profiles is the job of `ant profile set`.